Two thresholds, 1e6 and 1e3, decide how money and counts are shortened in dashboards from Anthropic's `/build-dashboard` skill (data plugin, knowledge-work-plugins repository). Reaching a million brings an `M` suffix, reaching a thousand brings `K`, and both keep one decimal. Under 1e3 the two formats differ: `'currency'` gives `$` with `toFixed(0)`, while `'number'` calls `toLocaleString()`. The `$` prefix appears on currency at every size. These rules live in the `formatValue` helper.

```javascript
case 'number':
    if (value >= 1e6) return `${(value / 1e6).toFixed(1)}M`;
    if (value >= 1e3) return `${(value / 1e3).toFixed(1)}K`;
    return value.toLocaleString();
```